**What discarded the conversation? Reset causes in the TypeScript Agent SDK**

The values `"clear"`, `"plan_mode_exit"`, `"fresh_session"`, and `"onboarding"` describe why a Claude Agent SDK session's conversation was thrown away. Claude Code v2.1.281 and later can report one of them on a `conversation_reset` message. The cause must not decide whether you reset, though: clear the transcript each time, even if the cause is missing or unfamiliar. It is delivered in the optional `trigger` field of `SDKConversationResetMessage`.

```typescript
if (message.type === "conversation_reset") {
  transcript = []; // always, whatever trigger holds
  console.log(message.trigger);
}
```